**The `model` attribute of a Bedrock agent in Terraform**

When the Anthropic Terraform provider (public beta) reads a Managed Agents agent on Amazon Bedrock through the `anthropic_beta_bedrock_agent` data source, it returns sixteen read-only attributes: `archived_at`, `created_at`, `created_by`, `description`, `execution_identity`, `id`, `mcp_servers`, `metadata`, `model`, `multiagent`, `name`, `resource_arn`, `skills`, `system`, `tools` and `updated_at`. One of them, `model`, describes the model that the agent uses, and it has four fields of its own.

The first field, `id`, names the model that powers the agent. It is distinct from the top-level `id`, which identifies the agent.

The second, `effort`, states how hard Claude works on each inference call. It takes one of five levels: `low`, `medium`, `high`, `xhigh` or `max`. A reader of the data source always finds a value here, because an effort that was not supplied is resolved to the per-model default at the time the agent is saved.

The third, `speed`, is the inference speed mode, and its available values are "standard" and "fast". The default is `standard`. Choosing `fast` yields significantly faster output token generation at premium pricing. Support for `fast` is not universal across models, and an invalid combination of model and speed is rejected at create time.

The fourth, `inference_geo`, gives the geographic region for model inference. It can be left unset, in which case requests fall through to the workspace's default_inference_geo.

```hcl
output "model_speed" {
  value = data.anthropic_beta_bedrock_agent.example.model.speed
}
```

This output assumes a data block named `example` and reports either "standard" or "fast".